`['type' => 'disabled']` is the value of the Anthropic PHP SDK's `thinking:` argument that switches thinking off, and its acceptance depends on model and effort level. Claude Opus 5 accepts it at effort `high` or lower and returns a 400 at `xhigh` or `max`. Claude Opus 5.5, Opus 5.6 and Sonnet 5.6 return a 400 for it at every effort level.

```php
thinking: ['type' => 'disabled'], // Opus 5 at effort high or lower
```